An engineering lead at a freight company is choosing add-ons for a team that works with Snowflake from Claude Code. Before recommending one, he wants to know what his engineers would get from it: whether it has commands for having code reviewed or handing off a task, and whether it covers getting set up.

The marketplace listing for the Snowflake Cortex Code plugin on claude.com names two kinds of components. The first kind is slash commands, which the plugin provides for two purposes: code review and task delegation. The second kind is skills, and the listing names three areas for them: routing, run, and setup.

Both of the lead's questions are therefore covered, the first by the slash commands and the second by the setup skill. These components come with the plugin's main function, which is automatically routing Snowflake prompts from Claude Code to Cortex Code for execution.